A backend developer exports long Claude remote session transcripts nightly and plans to save the paging cursor in a database, decoding it to work out an offset for the next run. Anthropic's Compliance API rules that out. On `GET /v1/compliance/apps/sessions/remote/{claude_remote_session_id}/messages`, the response's `next_page` value is an opaque token whose format may change without notice, so it should be neither parsed nor stored long-term.

The intended use is a simple loop. She makes the first request, reads `next_page`, and passes it back unchanged as `page` to retrieve the following page. When `next_page` is null, no rows exist after the current page and the loop ends. Each page holds at most `limit` messages, 100 by default and 1000 at most. Her job should keep the token only while paging through a transcript.